**Q: What does the spreadsheet from litigation-legal's /claim-chart skill look like, row by row? And where do the quotes go?**

In the litigation-legal plugin of Anthropic's claude-for-legal repository, /claim-chart gives each element of the claim its own row. When several targets are being compared, it uses one row per element × target instead. Every evidence column has a hidden partner, a source column that holds the verbatim quote and the pin cite (the exact location in the document). Hovering over a cell shows that quote, through cell comments in Excel or notes in Google Sheets. Each evidence column also gets a `Verified` column, which is blank by default and is there for the reviewer to mark.